**Removing an external key config and reading the reply**

Removing an external key config through the Claude API takes a `DELETE` request with the config's ID in the path.

```
DELETE /v1/organizations/external_keys/{external_key_id}
```

The reply tells the caller which External Key was deleted through the string field `external_key_id`, and it identifies itself with `type: "external_key_deleted"`. That reply object is named `ExternalKeyDeleteResponse`, and the operation that returns it is Delete External Key, one of the beta External Keys endpoints for organizations.